**Q: Which Anthropic C# SDK version do I need for the 5.5 models? I assumed Opus, Sonnet and Haiku all landed together.**

They arrived in three separate releases of the Anthropic C# SDK, about two weeks apart from first to last:

| Model ID | SDK version that added it | Release date |
|---|---|---|
| `claude-opus-5-5` | 12.50.0 | 2026-09-22 |
| `claude-sonnet-5-5` | 12.51.0 | 2026-09-28 |
| `claude-haiku-5-5` | 12.54.0 | 2026-10-07 |

Opus came first, Sonnet followed six days later, and Haiku came last. Version 12.54.0 is therefore the earliest release that includes all three model IDs. A project on 12.51.0, 12.52.0 or 12.53.0 has an SDK that includes `claude-opus-5-5` and `claude-sonnet-5-5` but predates the addition of `claude-haiku-5-5`.